A percentage means little to Fatima, a data scientist planning a week of experiments. "54% used" doesn't tell her how many dollars remain, so she works it out on a calculator each morning.

Claude Code can show the money directly when her Claude apps gateway spend limit is displayed by recent enough software. With v2.1.284 or later on both her machine and the gateway server, the **Spend limit** bar in `/usage` gives her estimated spend and her cap in US dollars, for example:

```text
$271.40 / $500.00 spent this month
```

The input to her status line script receives the same amounts plus the cap's period (caps are daily, weekly, or monthly). Updating only her laptop isn't enough; the gateway server must also reach v2.1.284. The spend figure is the gateway's own estimate, the one it uses to enforce the cap.